After moving his warehouse support bot to server-held conversations, Daniel tidied his code and removed the caching line from follow-up requests. He assumed that a conversation stored on Anthropic's side must be cached already.

That assumption is wrong. Message threads, a Claude API beta (`message-threads-2026-08-12`), spare him from re-uploading the conversation, but they do not cache the prompt. Prompt caching, which saves the model from reprocessing the same prefix, is a separate lever. To get both, Daniel keeps `cache_control` on every request, including those that continue a thread. In Python:

```python
request = {
    "cache_control": {"type": "ephemeral"},
    "messages": history[-1:],
    "thread": {"type": "continue", "previous_message_id": previous},
}
```

The model and `max_tokens` go in as usual, `history[-1:]` is the newest message, and `previous` is the last response's ID. He can check `usage.cache_read_input_tokens` on a response to see whether the cache was read.